**Q:** Rules for entering data into a model template without wrecking it?

**A:** There are five "golden rules" in the 3-statement-model skill from Anthropic's anthropics/financial-services repository:

1. Edit only input cells. Never overwrite a cell containing a formula unless you are intentionally replacing that formula.
2. When copying data, use Paste Values (Ctrl+Shift+V) to preserve cell references.
3. Match the template's units, checking whether it uses thousands, millions or actual values before entering data.
4. Follow the template's existing sign convention, such as whether expenses are positive or negative.
5. Check for circular references, and if the template uses iterative calculations, make sure Enable Iterative Calculation is turned on.